Users of a market-research chat app ask for a long competitor study and then type "how's it going?" In the developer's current design, the lead agent is busy relaying notes from one helper to the next, and the user waits without an update.

A dynamic workflow in Claude Managed Agents (beta) removes that relay work. Claude writes a program that orchestrates the agents without Claude's direct involvement, and the server runs it in the background. Context and results pass programmatically from one agent to another. The main session thread is therefore free to talk with the user, and it can check in on a running workflow and report progress. It can do so for one workflow or several, for instance a pricing study and a feature comparison running at once. The developer should state in the agent's system prompt when to use a workflow run.